Staff at a shipping-container depot copy gate records between a desktop program and a web portal. A developer wants Claude to do the clicking and wonders where the screenshots end up.

The Claude Messages API has two client-side tools for this, meaning that the actions run in the developer's environment. With computer use (the `computer` toolset or tool), screenshots and files are captured and stored there, not by Anthropic. With browser use (the `browser` toolset), Anthropic doesn't run the browser actions or retain page content beyond standard API handling.

Both are eligible for zero data retention (Legacy ZDR and the beta EFS ZDR). They part ways on HIPAA readiness: computer use is eligible and browser use is not covered. The API doesn't block requests that include the browser use tool, so a successful call is no sign of coverage.